**Glossary: the parts of a Claude Cowork plugin**

**Plugin.** Claude Cowork, Anthropic's desktop product for knowledge work, is a generalist out of the box. A plugin turns it into a specialist for a particular function by bundling three things: skills, subagents and connectors.

**Skill.** A skill is an encoded workflow, stored as a markdown file, that tells Claude how a team does something. A variance analysis skill, for instance, knows which tables to query, what to compare against and how the CFO likes the output formatted. A user can call a skill with a slash command, or Claude can trigger it automatically on recognizing that it is relevant.

**Subagent.** A subagent is an autonomous workflow that Claude runs from start to finish without the user watching. One example monitors regulatory filings across jurisdictions and flags what is material to the business. That example resembles the category where Anthropic's deployment guide says functional leads tend to see the biggest return: work that mattered but was never a P0 and went undone for lack of time. The guide's cases are regulatory monitoring across forty jurisdictions that a legal team couldn't staff, per-account sales dashboards and a quarterly competitive sweep.

**Connector.** A connector is a two-way integration through which Claude reads from and writes to a system the team already uses. Salesforce, Slack, BigQuery, Docusign, Jira and Google Workspace are among those systems. Connectors respect existing permissions, so Claude sees what the user sees.

**MCP.** Connectors are built on the Model Context Protocol, a universal standard for connecting AI applications to external data and tools.